Permanent loss of `/workspace` files, for finished sessions too, comes with enabling the egress gateway on a Kubernetes install of self-hosted Claude Managed Agents, so save what you need beforehand. The reason is that sandboxes predating `cma-egress` can't launch workers afterward and have to go. An environment that has never run a session skips this cleanup. Otherwise, scale `cma-dispatcher` to 0 replicas, then delete all `sandboxwarmpools` and `sandboxclaims` in namespace `cma`, plus all `sandboxes` on Google Kubernetes Engine (GKE). Cleanup is done when `kubectl -n cma get sandboxes,pods,pvc` returns nothing.